What belongs in the conversation history: the words on screen, or everything that Claude returned? The developer of a wedding planning assistant faces this while adapting Anthropic's sample Python loop for async tools on the Claude Messages API. Her slow seating optimizer gets a `"running"` result first and its outcome minutes later.

The history needs everything. A response can have thinking blocks, so the loop should put each response's whole `content` into `messages`, and the sample does exactly that. Extracting the text and storing only that string would drop those blocks.

Display is a separate matter. The sample prints only `text` blocks, so text that comes back as a `thinking` block is stored but never shown to the couple using the app. The sample also leaves out the `thinking` parameter itself. She keeps the storage code as it is and reviews the printing code separately.